`/portfolio-status`, in Anthropic's litigation-legal plugin, counts matters under four materiality categories: Reserved, Disclosed, Monitored and None. A total exposure, taken at the midpoint, is given only for Reserved and Disclosed. The skill says that exposure midpoints are rough and should be labeled so. A separate table breaks matters down by stage: pleadings, discovery, dispositive motions, trial prep, settlement and appeal.